**Checking what Claude has saved for a single channel**

An administrator at a property management company is tidying up Claude Tag's settings for the maintenance channel and wants to read what Claude has saved there. Claude Tag keeps memory files for each workspace, and for each channel that has memory of its own, and they can be opened from that workspace's or channel's page.

The steps are short:

1. Go to the **Channels** tab under **Claude's access**.
2. Open the page of the workspace or the channel.
3. Open its **⋯** menu and choose **View memory files**, if the menu lists it.

The option does not appear in every menu, and a channel has files to review only when it has memory of its own. Owners of the Claude organization can also read each workspace's or channel's memory files on the **Memory** tab of the **Activity** page.